An architecture firm's internal tool asks Claude to cross-check construction drawing sets delivered as PDFs. A typical set has 400 pages. The developer's code cuts each set into four 100-page requests, and a conflict between page 30 and page 350 goes unnoticed because those pages never appear together.

The 100-page split reflects an older media limit, the cap on how many images or PDF pages one Claude API request may hold. On March 13, 2026, that limit rose from 100 to 600 images or PDF pages per request when using the 1M token context window. A 400-page set is within the new cap and can go in a single request. The condition matters: the higher figure applies with the 1M window, which Claude Opus 4.6 and Claude Sonnet 4.6 provide at standard pricing without a beta header. Sets above 600 pages still need splitting.